**`MCP_CONNECTION_NONBLOCKING` and `alwaysLoad`**

`MCP_CONNECTION_NONBLOCKING=0` restores the older way that the Claude Agent SDK for TypeScript connected to MCP (Model Context Protocol) servers: waiting up to 5 seconds before the first query.

```bash
export MCP_CONNECTION_NONBLOCKING=0
```

The setting matters because version 0.3.142 changed the default, as a breaking change, to connecting in the background. Sessions start immediately, and a slow server reports `status: "pending"` in `init` until it is ready. For a per-server alternative, marking a server `alwaysLoad: true` requires that server in turn 1.